A host that sets `CLAUDE_CODE_RESTRICT_PERSONAL_CONFIG` does not stop a person's Claude Code mod from deleting that person's deny rules, or from writing `autoMode`, `permissions`, `hooks` and `env` into the user settings file, once a certain `sec-default` option is enabled. The organization's managed values keep precedence, and `allowManagedPermissionRulesOnly`, `allowManagedHooksOnly` and `forceHotReloadPrompt` remain available as neighbouring controls. The option that grants this write access is `allowModsToWriteUserSettings`.